Google Analytics Skills – Automations.app, a plugin with 12 Google Analytics 4 (GA4) skills, appears in the Claude marketplace under three categories: Data, APIs and Databases. Its developer tier is Verified. That tier means the plugin comes from a developer whose identity Anthropic has verified, and the developer in this case is Automations.app.